The evening before Anthropic's "Picking the Right Model" workshop, an attendee with no evaluation of her own has installed tau2-bench, Sierra's benchmark for agentic tool use. She wants a cheap way to confirm that everything is connected.

The workshop's τ-bench setup guide provides a one-task smoke test on the airline domain, with Claude Haiku 4.5 as both the agent and the simulated user:

```bash
tau2 run \
  --domain airline \
  --agent-llm anthropic/claude-haiku-4-5 \
  --user-llm anthropic/claude-haiku-4-5 \
  --num-tasks 1 \
  --num-trials 1
```

One task and one trial keep it small. The run takes 1-2 minutes, and the terminal may sit quietly while the agent and simulated user exchange turns, so a silent screen does not mean it has hung. A clean exit with the `Agent Performance Metrics` panel shows that the wiring works.